A freelance programmer who also takes photographs publishes in less common places. He writes technical articles for a developer community, shares pictures on a smaller photo network, keeps an old blog, and drops updates into a team chat. He wonders whether a social publishing plugin for Claude reaches any of them.

The Claude marketplace listing for A1 Lane names four such services beyond its main list of networks. It says the plugin "also connects DEV (unofficial), Slack (limited), Tumblr and Pixelfed (limited) for posting from AI." The labels differ from one service to the next. The DEV connection is marked unofficial, while the Slack and Pixelfed connections are each marked limited. Tumblr is the only one of the four with no qualifier attached. When he plans where A1 Lane will post his articles, photos and updates, those three caveats belong in the plan.